**We don't have any device management set up. Is there still a way to push one Claude Code config to all our developers?**

Yes. Claude Code has a feature called server-managed settings, available to Claude for Teams and Claude for Enterprise customers. An organization Owner defines the configuration centrally in the claude.ai console, and Anthropic's servers deliver it, so no device management infrastructure is needed.

Each Claude Code client fetches the settings automatically, but two conditions apply. The user has to authenticate with an eligible credential, and they have to be on a platform where server-managed delivery is supported. Check that your developers' credentials and platforms qualify before you count on the configuration reaching everyone.